An agent that saves without error yet has none of its Model Context Protocol (MCP) tools can point to a name resolution issue in self-hosted Claude Managed Agents. This happens when the MCP server's hostname is on the allowlist but every address it resolves to is private. The cause is the server's default behavior, which is to reach an allowed hostname at a public address and nowhere else.